"Can I use `join_url` with Meeting SDK?" is a common forum question, and the partner-built Zoom plugin for Claude answers in its REST API skill that developers usually do not. The `join_url` link serves participants joining through Zoom clients or web join links. An SDK integration works from a different pair, the meeting number and a signature generated on the server, and that pair is what the Zoom Meeting SDK expects in the usual case.